**`span.model_request_end` as the close of a preview**

`span.model_request_end` is emitted in the Managed Agents (beta) session stream of the Claude API when a model request completes. It has a second role on connections that receive previews through `event_deltas[]`. A preview opened by `event_start` normally ends with the buffered event, the complete version of what was previewed. If the model request ends early because of an error or an interrupt mid-stream, that buffered event is never produced, and the request's terminal `span.model_request_end` closes the preview in its place.